# Code review: deprecated organization IDs in a Compliance API parser

This Python function reads activities that were already fetched from `GET /v1/compliance/activities` and parsed into dictionaries.

```python
def summarize(activity):
    kind = activity.get("type")
    if kind == "org_idp_connection_deleted":
        for m in activity["role_mappings_removed"]:
            print(m["organization_id"], m["idp_group_name"], m["role"])
    elif kind == "org_join_proposal_decided":
        print(activity["incoming_organization_id"], activity["approved"])
```

**Comment 1.** Inside `role_mappings_removed`, the list of group-to-role mappings removed with an identity provider connection, `organization_id` (a value like "org_01Ab...") is deprecated. Read `organization_uuid` first. Events recorded before that field existed lack it, so keep a fallback.

**Comment 2.** `role_mappings_removed` is optional, and direct indexing fails when it is missing.

**Comment 3.** The function ignores `seat_tier_mappings_removed`, the optional list of group-to-seat-tier mappings removed in the same deletion. Its entries have `idp_group_name`, `seat_tier`, `organization_uuid` and `organization_id`.

**Comment 4.** `org_join_proposal_decided` records approval or rejection of a proposal for an organization to join a parent organization, in the boolean `approved`. Its `incoming_organization_id` is deprecated in favor of `incoming_organization_uuid`. Each of the two is optional and unset on events recorded before it existed, so the code must tolerate having neither.

```python
def summarize(activity):
    kind = activity.get("type")
    if kind == "org_idp_connection_deleted":
        for m in activity.get("role_mappings_removed", []):
            org = m.get("organization_uuid") or m["organization_id"]
            print(org, m["idp_group_name"], m["role"])
        for m in activity.get("seat_tier_mappings_removed", []):
            org = m.get("organization_uuid") or m["organization_id"]
            print(org, m["idp_group_name"], m["seat_tier"])
    elif kind == "org_join_proposal_decided":
        org = (activity.get("incoming_organization_uuid")
               or activity.get("incoming_organization_id"))
        print(org, activity["approved"])
```